Twenty-four hours, down from two to three days, is the turnaround that Anthropic reported for legal review of its marketing content once a Claude-based self-check went live. Every blog post is still read by a lawyer. What changed is that obvious issues are cleared beforehand, leaving lawyers' review time for judgment calls. The self-check is the legal team's Marketing Material Self-Review Tool.